An IT services owner bidding on a government contract worries that one requirement will slip between three volumes of response. The grant-rfp-writer skill in Anthropic's Small Business plugin handles this with a compliance matrix, a table that maps every solicitation requirement to the part of the response that answers it. Its drafting reference shows this example:

```
Req    Source        Requirement                     Answered in    Status
L-3.1  Sec L p.14    Technical approach, ≤10 pages   Vol I §2       Draft
L-3.2  Sec L p.14    Past performance, 3 refs        Vol I §3       Draft
L-4    Sec L p.16    SF-33 signed                    Vol III        Not started
M-2    Sec M p.19    Key personnel resumes           Vol I §4       Missing 1
```

Every row gets a status, so the owner can see that a form is not started or a resume is missing. The reference warns that a requirement with no row is the one that gets missed, and that evaluators are usually required to reject rather than allowed to overlook.